**Design note: a tool catalogue for a Go service on the Claude API**

Our service builds tool lists in one package using the Anthropic Go SDK. This note records the rules that package follows.

*One element type.* Every entry in `Tools:` is an `anthropic.ToolUnionParam`. A tool we define ourselves is a `ToolParam` wrapped through `OfTool`. A tool Anthropic defines goes in the `Of*` field that matches it. With `addTool` as our custom `ToolParam`, the base list is:

```go
tools := []anthropic.ToolUnionParam{
    {OfTool: &addTool},
    {OfWebSearchTool20260318: &anthropic.WebSearchTool20260318Param{}},
    {OfBashTool20250124: &anthropic.ToolBash20250124Param{}},
    {OfTextEditor20250728: &anthropic.ToolTextEditor20250728Param{}},
    {OfCodeExecutionTool20260120: &anthropic.CodeExecutionTool20260120Param{}},
}
```

*Empty literals are intentional.* Anthropic-defined tools are version-suffixed `Param` structs, and reviewers need not ask why `Name` and `Type` are unset. Those fields use `constant.*` types that marshal correctly from their zero value.

*Tool search gets constructors.* `ToolSearchToolRegex20251119Param` and `ToolSearchToolBm25_20251119Param` cannot rely on `{}`, because `Type` there is a string enum that has to be assigned. The regex constructor sets `anthropic.ToolSearchToolRegex20251119TypeToolSearchToolRegex20251119`, and the BM25 one sets `anthropic.ToolSearchToolBm25_20251119TypeToolSearchToolBm25_20251119`.

*Optional tools.* Memory is `MemoryTool20250818Param`. Web fetch is `WebFetchTool20260318Param`, and callers who want to skip its cache get a variant with `UseCache: anthropic.Bool(false)`.

*The advisor has a separate path.* `BetaAdvisorTool20260301Param` lives in the beta namespace, so requests using the advisor tool are sent with `client.Beta.Messages.New`.